Last month a developer at a solar-panel installer copied the sender addresses out of her collector's log and told the firewall to accept only those. Her quoting assistant runs on Claude Platform on AWS, and she wonders whether that rule will keep working.

It can't be relied on. On Claude Platform on AWS, the IP addresses that OpenTelemetry span deliveries come from can change, so an IP allowlist may start blocking real traffic. Deliveries should be authenticated with a request header instead.

A destination, the configuration that holds the OTLP endpoint and how to authenticate with it, includes request headers. She adds a secret there, for example:

```
authorization: Bearer YOUR_OBSERVABILITY_API_KEY
```

Her collector or reverse proxy then checks that value. A wrong authentication header typically shows up as an HTTP error with status 401 or 403 when she hovers over **Failing** in the Console's **Delivery** column.